`legal-hold` is a skill in `litigation-legal`, the Litigation Counsel Plugin of Anthropic's claude-for-legal repository. It issues, refreshes, releases or reports the status of legal holds. The skill writes a `.docx` notice and updates the `legal_hold` fields in the portfolio log. Its command form takes a matter slug and an action flag:

```
/litigation-legal:legal-hold [slug] [--issue/--refresh/--release/--status]
```